The integrator prompt of the Clinical Trial Forecast skill, in Anthropic's anthropics/life-sciences repository, requires the synthesis for a report section to keep a final part titled "Open questions", and those questions must be specific. It also defines what the agent hands back. The prompt's last line names two outputs, the second of which is a list of strings:

```
Return `synthesis_markdown` and `open_questions` (list of strings).
```